Someone tied up all day cannot always open Claude to ask a question, and the work they left half finished tends to sit still. A proactive agent addresses both gaps: it can spot incoming work or updates and make the first move before the person has started anything, and it can carry on coordinating existing work once they leave, including after they close the app. That existing work may be something they started by themselves or together with Claude. The proactive agent that does this is Claude Duet.